After a long night tracing an outage, a site reliability engineer wonders whether an agent could find the cause of such failures, and how anyone would check its answer. The company behind the Bits Investigation agent describes a method on Anthropic's Claude Platform page. Its incident investigation evals use real production incidents. The agent produces a root cause analysis, an account of what underlay the incident, and that output is evaluated against root causes identified by the company's engineers. On these evals the customer called Claude Fable 5.1 "a leading model." It said Fable 5.1 demonstrated stronger reasoning than Opus 5 and "successfully diagnosed the most complex production incidents we've tested." The claim is the customer's and applies to its own evaluations.